**Q: I came across something called funding-digest in Anthropic's financial-services repo. What is it?**

It is a skill in the partner-built S&P Global plugin, kept in the GitHub repository anthropics/financial-services at `plugins/partner-built/spglobal/skills/funding-digest/SKILL.md`. Its title is "Weekly Deal Flow Digest". The skill generates a single-slide PowerPoint (PPTX) file that summarizes the key takeaways from recent funding rounds and notable capital markets activity. Coverage follows the sectors or companies that the user watches, and the data comes from S&P Global Capital IQ. The plugin's README says that its skills are provided as-is and that generated outputs and data are not guaranteed to be correct, so a slide should be verified before anyone relies on it.